`Type()` is the Claude API Go SDK method that gives the API error type string, a category name like `"overloaded_error"` or `"authentication_error"`. It serves as an alternative to branching on the numeric `StatusCode`. Go code first unwraps the returned error into `*anthropic.Error`, the SDK's single type for non-2xx responses, and then calls the method on it.

```go
var apierr *anthropic.Error
if errors.As(err, &apierr) {
    fmt.Println(apierr.Type())
}
```